# Glossary: terms in the Claude API skill's eval harness

These terms come up when the Claude API skill (`/claude-api build-eval`) builds an eval for a Claude-powered application around its JavaScript starter runner, `shared/evals/report/runner-scaffold.mjs`.

**Runner.** The program that sends each input case through the application and grades the output.

**Variant.** One version of the application under test, kept in a directory named `baseline`, `v1`, `v2` and so on.

**Hillclimbing.** Improving the application over repeated rounds, each with a new variant. The scaffold anticipates it. It accepts `--variant`, `--model`, `--reps` and `--timeout-s`, names files by repetition so that runs can resume, handles a frozen pairwise reference, and treats `_state.json` as read-only. A later `v2` therefore costs a single flag, with no restructuring.

**Safeguards.** The scaffold has five: backoff with jitter, a wall-clock ceiling on every case, an assertion about which model served the request, a failure sidecar, and the harness-integrity gate.

**Harness-integrity gate.** A change detector. When the user passes `--approve-harness`, the scaffold stores a sha computed over the runner, over any lockfile beside the runner or in the directory it is launched from, and over `_state.json.harness_paths`. Edits inside `node_modules/`, or to a file that `harness_paths` omits, go unnoticed.

**Allowlist entry.** The permission that lets the runner command execute in unattended hillclimb rounds. For those rounds this entry is the security boundary, and the sha is not.

**Flow directory.** The folder `.claude/hillclimb/<flow>/` in the user's project, which a report builder takes as its argument.

**Report builder.** Either `build-report.mjs` (full) or `build-report-lite.mjs` (lightweight), both belonging under the skill's `shared/evals/report/`. They read an identical flow directory and each writes `trajectory/scores.tsv`. Presence on disk in the extracted skill directory decides which one runs.